**Debugging a refused EKS token exchange**

A developer posts a pod's projected token to `https://api.anthropic.com/v1/oauth/token` and gets no access token, only a `401` of type `authentication_error` reading `Authentication failed`. The rejection by itself gives nothing to act on, since this Workload Identity Federation error is opaque. The Claude Console holds the missing detail: the deny reason appears on its authentication history page, reached at `platform.claude.com/keys/workload-identity?tab=history`.